The data-visualization skill in Anthropic's Data Analyst plugin lists "Appropriate aspect ratio" among its layout principles and ties the shape of a chart to what it shows. A time series, which plots values over time, should be wider than it is tall, with a ratio between 3:1 and 2:1. Charts that make comparisons can be squarer.